Which agent ran a given session, and what state is that session in? A Developer or Admin working with Claude Managed Agents (beta) can answer from a single workspace-wide list in the Claude Console. Alongside agent and status, each entry shows token usage, cost, who created the session, and when. Selecting an entry brings up the session viewer, which other roles cannot access. The list is the Sessions page, at `platform.claude.com/sessions`.